**I figured my personal PR Steward settings always win on my own pull requests, but it seems to be following the repo's file. What's the order?**

Once PR Steward has started on a GitHub pull request, the repository's `.claude/skills/steward/SKILL.md` applies wherever it disagrees with your own settings in **Settings > Code** on claude.ai. What you saw is expected.

Comments add two more rules. Your comments on a pull request override your own settings on that pull request. A comment that asks PR Steward to stop or hold off goes further and also overrides the repository's file.

This order covers what PR Steward does after it starts. Whether it starts at all depends on the option that you select and the **Include your draft PRs** toggle, which are checked before any instructions are read.